Someone who wants a new version of their website, or a landing page for a business, can start from nothing more than a link. On claude.com, the Claude marketplace lists a plugin built for exactly that job, taking a web address as its input and producing a redesign or a landing page design from it. That plugin is called Website Redesign & Landing Page Design.